Ravi builds inspection software for a factory and feeds pictures from two machines into a live video session. One machine's library produces each frame as a single block of memory. The other produces three separate planes. He would prefer not to repack either one.

The Zoom Video SDK for Linux accepts both shapes. According to the API reference in the Zoom plugin from Anthropic's `knowledge-work-plugins` repository, the raw video sender `IZoomVideoSDKVideoSender` has two overloads of `sendVideoFrame`:

```cpp
class IZoomVideoSDKVideoSender {
public:
    virtual ZoomVideoSDKErrors sendVideoFrame(char* frameBuffer,
                                             int width, int height,
                                             int frameLength,
                                             int rotation) = 0;
    // Alternative with Y, U, V planes
    virtual ZoomVideoSDKErrors sendVideoFrame(char* yBuffer, char* uBuffer, char* vBuffer,
                                             int width, int height,
                                             int frameLength,
                                             int rotation) = 0;
};
```

For the first machine Ravi passes one `frameBuffer`; for the second he passes `yBuffer`, `uBuffer` and `vBuffer`. Both overloads then take `width`, `height`, `frameLength` and `rotation`, and both return `ZoomVideoSDKErrors`.